**Q: I'm adding the `advisor_20260301` tool to a Messages API request. Is putting it in `tools` enough, or does something else have to be switched on?**

The tool entry alone is not enough, because you also need a beta header. The advisor tool is in beta, and using it on Claude's Messages API requires this header value:

```
advisor-tool-2026-03-01
```

Two similar-looking identifiers are involved, so keep them apart. `advisor_20260301`, with an underscore and an unbroken date, is the tool type that goes in the request's `tools`. `advisor-tool-2026-03-01`, with hyphens, is the beta header. With both in place, the executor model handling your request can consult a higher-intelligence advisor model mid-generation for a plan or course correction.